**What to gather before enabling Canvas in Claude for Education**

Three pieces of information are required on the Claude side of the Claude LTI, the integration with the Canvas Learning Management System: the Canvas Domain, the Client ID and the Deployment ID. Both IDs are looked up in the Canvas admin area. An administrator enters all three and confirms with "Save Changes," after which an enabled status should appear. The place to enter them is the settings modal of the Canvas connector, under Organization settings > Connectors.